A seat, in Claude for government, is the entitlement that lets one person use Claude. No seat stands alone, because each one belongs to a seat tier. For that reason, the limits on a billing account's seat pool are checked tier by tier when a tenant administrator allocates seats to organizations in the tenant admin portal.